**My plan: have the agent unpack a 14 GB archive in its sandbox and load it all into memory. It's the cloud, so resources just scale, right?**

Not that far. A cloud sandbox in Claude Managed Agents (beta) offers up to 10 GB of disk space and up to 8 GB of memory, and 14 GB exceeds both ceilings. Restructure the job so that the agent works on pieces that fit within those limits.

Consider how the data gets in as well. Network access is set on each environment, and it takes one of two values: `unrestricted` or `limited`. Check which mode your environment uses before relying on a download. All of these figures apply to `cloud` environments; a self-hosted sandbox has whatever your worker provides.